Catching small errors before an initiation report is delivered means confirming that the company name and ticker symbol are free of typos, the dates are right, and every calculation has been verified. It also means checking that each chart agrees with the text describing it and that numbers are formatted properly with $ signs, % signs and commas. This accuracy list is part of the Writing Quality checks in the initiating-coverage skill's quality checklist, in the equity-research plugin of anthropics/financial-services.